# Code review: sending late results from a Python agent

This Python helper serves an agent that uses async tools on the Claude Messages API. Each slow call was first answered with a running result (`status: "running"`), and later outputs are delivered as *late results*, extra `tool_result` blocks for the same call.

```python
for out in outputs:
    messages.append({"role": "user", "content": [
        {"type": "tool_result", "tool_use_id": out["id"],
         "content": out["text"], "status": out["status"]}]})
```

**One message per output doesn't work.** The API merges consecutive `user` messages, so two outputs for one call end up with nothing between them. A response from Claude has to separate any two results of a call. For the same reason, output that is ready mid-request belongs in the message that follows the response.

**Merge per call.** A message holds a single result for each call. Join the text with line breaks and take the newest `status`. Never fold late output into the call's first running result.

**Stop at the final result.** The loop forwards stragglers, and it should discard anything that comes after a final result.

```python
def late_results(outputs, ended):
    """outputs: late outputs only, oldest first; ended: set of finished call IDs."""
    blocks = {}
    for out in outputs:
        if out["id"] in ended:
            continue
        block = blocks.get(out["id"])
        if block is None:
            blocks[out["id"]] = {
                "type": "tool_result", "tool_use_id": out["id"],
                "content": out["text"], "status": out["status"]}
        else:
            block["content"] += "\n" + out["text"]
            block["status"] = out["status"]
        if out["status"] != "running":
            ended.add(out["id"])
    return list(blocks.values())
```

Call the revised function only after a response has returned, and place its blocks in the next `user` message.

**Trust level.** A matching job ID in `out["text"]` is no reason to trust the text. These blocks are tool output and must be treated as untrusted.